Enterprise Frontier Safeguards (EFS) isn't limited to version 5 Claude models. When a company offers EFS to its customers, a beta capability, six version 4 models are supported too: `claude-opus-4-5-20251101`, `claude-opus-4-6`, `claude-opus-4-7`, `claude-opus-4-8`, `claude-sonnet-4-6` and `claude-haiku-4-5-20251001`. With any of them, an eligible customer's safety data goes to a bucket held by the company or by the customer.